While reviewing a pull request for a Zoom Phone integration, senior engineer Farid notices that some permission strings for people-related calls end in a suffix and some don't. He wants to know which calls offer the plain form.

The Users table in the granular scopes reference of the Zoom plugin, part of Anthropic's knowledge-work-plugins repository, splits into two kinds. A granular scope is the OAuth permission string listed for a Zoom API endpoint. Endpoints for a user's profile, profile settings, calling plan, shared access setting and customized outbound caller ID numbers each list an unsuffixed scope along with `:admin` and `:master` versions. Endpoints for listing phone users, batch operations and user policy list only `:admin` and `:master`.

So `phone:read:user` is listed in plain form for "Get a user's profile", while "List phone users" offers only `phone:read:list_users:admin` and `phone:read:list_users:master`.